# Worked example: a private GitLab marketplace for Claude Code

A platform team keeps its Claude Code plugin marketplace, a catalog of plugins, in a private repository on an internal GitLab server. It wants the marketplace registered on macOS and Windows laptops through managed settings, the policy each machine reads.

**Step 1: choose the source type.** The `github` type, which takes a `repo`, doesn't match this host. The `url` type would fit if the team served a hosted `marketplace.json` at an address. For GitLab or another internal host, the `git` type with a `url` is the match:

```json
{
  "extraKnownMarketplaces": {
    "platform-tools": {
      "source": {
        "source": "git",
        "url": "https://gitlab.example.com/platform/platform-tools.git"
      }
    }
  },
  "enabledPlugins": {
    "code-formatter@platform-tools": true
  }
}
```

**Step 2: package it for MDM (mobile device management).** The format differs by platform. The macOS policy is a plist in which `extraKnownMarketplaces` and `enabledPlugins` are top-level keys. The Windows policy holds the complete JSON document as one string in a registry value.

**Step 3: consider the file alternative.** The team could instead save the JSON as `managed-settings.json` at each platform's system path. Further files can go in the `managed-settings.d/` drop-in directory that sits beside it.

**Step 4: check repository access.** Because the repository is private, every developer needs read access. The clone happens with git on the developer's machine, uses credentials already stored there, and never prompts. Two contractors have no GitLab accounts, so the team serves them with a seed instead.